Finding a particular meeting, transcript or note through a natural-language request to Claude depends on a connection to the account where that material is kept. Wispr Flow offers such a connection through its Claude marketplace integration. According to the Wispr Flow listing, Claude can query the account once it is connected, and "Everything stays tied to your account, accessed only when you ask."